Every attempt to list employees' Claude conversations from a retail chain's audit dashboard comes back as 403 Forbidden. The developer reused the credential from the company's administration scripts, a key that begins with `sk-ant-admin01-`, and assumed it could reach everything.

That prefix marks an Admin API key, and the Compliance API session endpoints on Claude Platform do not accept one. The rule covers both endpoint families: local sessions, which run on users' machines, and remote sessions, which run in the cloud. A call to either family authenticated with an Admin API key returns 403 Forbidden.

The fix is to switch to a Compliance Access Key with the `read:compliance_user_data` scope, in a Claude Enterprise organization. The dashboard should also be planned as a viewer, since both families are read-only and cannot be used to change sessions.